Which day of launch week was heaviest, and on which model? The founder of a trivia-quiz app asks her Python developer, who so far has only eyeballed charts.

The Usage and Cost Analytics API (beta) answers with one Python SDK call that sets a date range, one-day buckets and grouping by model:

```python
import anthropic

client = anthropic.Anthropic()

rows = client.beta.organization.analytics.usage.list(
    starting_at="2026-09-01T00:00:00Z",
    ending_at="2026-09-08T00:00:00Z",
    time_bucket_width="1d",
    group_by=["model"],
    limit=10,
)

for row in rows:
    print(f"{row.starting_at} {row.group.model}: {row.usage.total_tokens}")
```

The result has one row for each model and day that has usage, so a day on which a model went unused produces no row for it. Rows arrive with the largest `total_tokens` first, which means the first printed line is the heaviest model-and-day pair of the week. The client reads its key from `ANTHROPIC_API_KEY`, and `limit=10` sets the page size only.